Addgene is a nonprofit repository, according to its listing in the Claude marketplace. The listing says that the repository holds plasmids, viral vectors, and other materials, and that these materials were developed by the global research community. The same listing presents an Addgene plugin for searching the repository's catalog of plasmids and viral preps from Claude.